**Q: I'm writing error handling for a script that registers our identity provider through the Claude API. I assumed the specific error code would be a top-level `code` field in the JSON. Is that where I should look?**

No, it sits deeper in the body. When a Create Federation Issuer request (`POST /v1/organizations/federation_issuers`) fails with an endpoint-specific error, the code is the value of `error.details.error_code` in the response body. Your script should read the `error` object, then `details`, then `error_code`.

For this endpoint, the value to match is `sandbox_egress_restricted`, which is returned with HTTP status 403. Keep a fallback branch as well, because the Claude API's general HTTP errors can also come back from this call.